EDGAR, the SEC's filing search at `sec.gov/edgar/searchedgar/companysearch.html`, is where the earnings-analysis skill in Anthropic's financial-services repository sends Claude for a company's filing. The skill's workflow says to search by ticker symbol. For quarters 1-3, the document wanted is the most recent 10-Q, the quarterly report. For Q4 it is the 10-K, the annual report. The workflow adds that the filing may be made 1-5 days after the earnings release.